**Three commands from setup to renewals**

Going from a fresh install to a list of upcoming renewals takes three commands. A new user begins with an interview:

```
/commercial-legal:cold-start-interview
```

Next comes a contract review, with a file name after the command:

```
/commercial-legal:review vendor-msa.pdf
```

The last step shows what is renewing:

```
/commercial-legal:renewal-tracker
```

This sequence of interview, review and renewal check is the quick start for the Commercial Counsel plugin, which Anthropic publishes under `commercial-legal` in its claude-for-legal GitHub repository.